A genomics core analyst finishes a sequencing analysis and has to share it with chemists and project managers who do not read scripts. He also loses days gluing one analysis step to the next.

Claude Science is Anthropic's product for this kind of work, designed for scientific discovery across research, publication and analysis. Anthropic says it works through research "like a skilled biologist," running analysis and tracing every step, so that less time goes to stitching pipelines together. For bioinformatics, Claude Science processes genomic data with validated pipelines. Claude connects to 10x Genomics and Benchling, then delivers annotated, reproducible reports. According to Anthropic, these reports can be shared with cross-functional teams without the need to provide complex code, which suits the analyst's chemists and managers.